**Q: We already run workers against Anthropic's hosted Managed Agents service. Do we need new ones for our self-hosted Claude Managed Agents server?**

Your existing workers can serve it after three steps:

1. Give the process that polls for work the values that the admin CLI, `cma-server-admin`, printed: `ANTHROPIC_BASE_URL`, `ANTHROPIC_ENVIRONMENT_ID`, and `ANTHROPIC_ENVIRONMENT_KEY`.
2. Start it with an empty `histchars`, `HISTFILE=/dev/null`, and `INPUTRC` naming a file, outside the working directory, that turns off completion.
3. Apply the production changes. Each session's container gets the work item's single-session secret through `ANTHROPIC_WORK_SECRET_FILE` instead of the environment key, plus a reachable `ANTHROPIC_BASE_URL`. Build SDK workers on the latest SDK. Check each session's image for the required packages, shell settings including `TERMINFO`, and the `cma-with-egress` and `cma-with-repositories` scripts.